**WSL: the `claude` command uses Windows Node**

On WSL, the `claude` command of Claude Code can end up running the Windows Node instead of the Linux Node. The cause is that the Windows PATH leaks into WSL and overrides nvm. To correct it, prepend your Linux node to PATH by adding this line to `~/.bashrc`:

```bash
export PATH="$HOME/.nvm/versions/node/$(nvm current)/bin:$PATH"
```